Some capabilities seem inevitable yet do not exist. Proteome-scale sequencing with the throughput of RNA-seq is one candidate, as are 3D tomographic imaging of live cells at molecular resolution, in vivo delivery of genome editing payloads to any cell type, and the design of highly efficient enzymes in the way other proteins are designed. Anthropic's Bio-Research plugin draws out such ideas by having a scientist complete "I can't imagine a future in which we don't have ____, but it doesn't exist yet." Its scientific-problem-selection skill calls this Intuition Pump #3, the "I Can't Imagine" Test.